# Lab exercise: inspect what Claude asks a desktop to do

**Goal.** Learn to recognize computer use calls by sending one request with the Anthropic Python SDK and reading the output. Nothing is executed in this lab.

**Step 1.** Run this script. The first item in `tools` enables the computer use toolset, and the call needs no beta header. The other two items declare the text editor tool and the bash tool, which Claude (here `claude-opus-5-6`) typically uses together with computer use.

```python
import anthropic

client = anthropic.Anthropic()

response = client.messages.create(
    model="claude-opus-5-6",
    max_tokens=1024,
    tools=[
        {"type": "computer_toolset_20260801"},
        {"type": "text_editor_20250728", "name": "str_replace_based_edit_tool"},
        {"type": "bash_20250124", "name": "bash"},
    ],
    messages=[{"role": "user", "content": "Save a picture of a cat to my desktop."}],
)
print(response)
```

**Step 2.** Find `stop_reason` in the output. If the model chose to act on the desktop, the value is `tool_use`, and `content` includes one or more `tool_use` blocks.

**Step 3.** Pick out the blocks marked `"toolset_name": "computer"`. Each one names a member tool, meaning a single action of the toolset such as `screenshot`, `left_click` or `type`. A click looks like this:

```json
{
  "type": "tool_use",
  "id": "toolu_01WkoTUvSHDzTBu2xnGk8Ep8",
  "name": "left_click",
  "toolset_name": "computer",
  "input": { "coordinate": [512, 742] }
}
```

**Check yourself.**

- *Where are a member call's arguments?* They are in the block's `input` field.
- *What does `type` receive?* It receives the text to enter, as in `{"text": "pictures of cats"}`.
- *What does `screenshot` receive in a typical call?* It receives the empty object `{}`.
- *Can one response contain more than one member block?* Yes, a click followed by a screenshot is an example.